One `if` statement in a vineyard's harvest-log summarizer lumps together "something went wrong" and "it's over", and hangs up on both. Summaries that hit a snag midway are saved as fragments.

Those are two separate events in a Claude Managed Agents stream, and a Java loop handles them in opposite ways. A session error does not end the loop, because work can stay open after it. The code reports the error and goes on reading events. Session termination is the signal to leave.

```java
for (var event : stream) {
    if (event.isSessionError()) {
        System.out.println("\n[Error]"); // no break here
    } else if (event.isSessionStatusTerminated()) {
        break;
    }
}
```

Here `stream` is the object returned by `client.beta().sessions().events().streamStreaming(session.id())`, and iterating it directly requires Anthropic Java SDK 3.3.0 or newer. A full loop has a second exit: an idle event whose `stopReason().isRequiresAction()` is false.